**Scoring a check that the skill stays unused**

A Claude Code plugin eval case can verify that Claude does not invoke a skill, for example on an unrelated request. The check is a `tool_used` grader on `Skill` with `min: 0` and `max: 0`. In a two-arm `claude plugin eval` run, graders on the `Skill` tool are normally left out of the score, yet this one should count both with the plugin and without it. Adding `arm: both` to its frontmatter gets it scored in each arm.